# How to Follow Up on a Call Blocked by Auto Mode in Claude Code 2.1.314

When Claude Code runs in auto mode, a check can block a tool call. Version 2.1.314 improved both the message shown at that moment and the screen used to review the call afterward.

1. **Read the block message.** It names the command that was stopped. It also says that Claude may retry and that auto mode checks again.
2. **Open the review screen.** The message points to `/permissions` for review:

   ```
   /permissions
   ```

3. **Go to Recently blocked.** This is the new name of the `/permissions` review tab. Its footer says what Esc will do with the rows you have marked, so read it before pressing the key.
4. **Make sure the whole call is readable.** Recently blocked will not approve a call that you can't read in full. A terminal too short to show the call triggers the same refusal.

If you write hooks that look at shell commands, check their `if` conditions after updating. A condition written for the Monitor tool now matches that tool's shell commands in the same way a Bash condition matches commands from Bash:

```
Monitor(tail *)
Bash(tail *)
```

The first pattern applies to shell commands run through Monitor and the second to those run through Bash, with the same matching behavior for both.